Ravi, a QA engineer, is asked to write a test plan for a Claude Code plugin command that queries an outside service. So far the author has only tried it once, with good input.

The command uses MCP (Model Context Protocol) tools, and the tool-usage guide in the mcp-integration skill of Anthropic's plugin-dev toolkit lists three kinds of test scenarios for such commands.

For successful calls, Ravi creates test data in the external service, runs the command that queries it, and verifies that the correct results come back.

For error cases, he tests with missing authentication, invalid parameters and non-existent resources, and verifies that errors are handled gracefully.

For edge cases, he tests with empty results, maximum results, special characters and concurrent access.

The author's single trial touches only the first kind, so Ravi's plan adds the other two.